**Contentful MCP: what the plugin is and what it depends on**

Contentful MCP is a plugin listed in the Claude marketplace at claude.com/marketplace/plugins/contentful-mcp. Its tagline is "Manage your content from Claude." Most of its listing describes a related component, the Contentful Remote MCP App, which governs what AI agents may do with content held in Contentful.

According to the listing, the Remote MCP App makes Contentful spaces accessible to AI agents so that they can perform content management operations. The agents work through tools, which are named operations that the app makes available to AI clients. After the app is installed, space admins get a dashboard in which they control exactly which Contentful tools those clients can use. Configuration is not shared across spaces: each space gets its own.

The listing gives two illustrations of how that control is used. A marketing team that is auditing content can be given read-only access. Developers who are building agentic workflows can have write tools unlocked.

One requirement comes before any of this. The Remote MCP App must be installed in a Contentful environment before the Remote MCP server can be used within that environment. The condition is stated per environment, so it applies to each environment in which a team wants to use the server.